**Q: Train went from 61% to 84% over our `/claude-api hillclimb` run. That's the win I put at the top of the PR, right?**

No, the top line comes from the test split. In a `/claude-api hillclimb` run on a Claude-powered app, the train cases are the ones whose failures were read while choosing changes, and the test cases were held out. The headline has three parts: the test score at baseline, the test score at the winning round, and the delta between them. Each of the two scores needs a confidence interval. Your jump from 61% to 84% can appear lower in the report as supporting detail, but it is not the claim. If the run used no split at all, report the whole-set delta and label it directional.